**New to this: after adding the finance plugins in Claude, do I have to switch them on each session?**

No. Anthropic's financial services plugins for Claude activate automatically as soon as they have been added. The plugins contain Skills, which are packaged workflows such as building a valuation model, and these are applied when they are relevant to what you're working on.

When you want a particular Skill without waiting for it to be picked up, invoke it manually during your session. There are two ways to do so: type "/" or click the "+" button. For example, typing `/dcf` followed by a company name calls the Skill that builds a DCF (discounted cash flow) valuation model.